**Moving an application off Claude 1**

A developer reviving Claude API code that names a Claude 1 model needs a different model ID, because Claude 1 has been unavailable since its retirement on November 6, 2024. The choice does not depend on which version the code used. For anything from `claude-1.0` through `claude-1.3`, including `claude-1.1` and `claude-1.2`, Anthropic's recommended replacement is `claude-haiku-4-5-20251001`.